**Q: My labmate keeps talking about building a "project ensemble" from the bio-research plugin. I'm new to this. What is that?**

A Project Ensemble is a set of possible projects that all share one core fixed parameter while the other choices vary. It belongs to the Parameter Fixation Strategy skill in Anthropic's bio-research plugin, where parameters are the choices that define a project, such as system, question or tool. The template reads:

```
Core Fixed: [X]

Possible Projects:
1. [X] + [A] + [B1] → [Outcome]
2. [X] + [A] + [B2] → [Outcome]
3. [X] + [C] + [B1] → [Outcome]

All share [X], but float other parameters
```

X appears in every line. Projects 1 and 2 differ in B1 versus B2, project 3 swaps A for C, and each combination leads to its own outcome.